`thinking.types.disabled`, found under `capabilities` in the Claude Models API, answers whether a model accepts this setting, which turns thinking off:

```
thinking: {type: "disabled"}
```

Its `supported` value is `false` for a model that rejects the setting with a 400 error. For a model that doesn't support thinking at all, the value is `true`. A `true` value is no guarantee of success: the API can refuse a `"disabled"` request on other grounds, such as an effort level that the model doesn't allow while thinking is off.